**Anthropic's HIPAA configuration and Claude Tag availability**

Anthropic's HIPAA configuration, when applied to Claude Code and Cowork in local mode, makes Claude Tag unavailable in that Claude organization. Claude Tag is Claude working in Slack channels on Team and Enterprise plans, and it depends on a pairing between a Slack workspace and a Claude organization. Ask your account team about a separate Claude organization, without that configuration, to hold the pairing. Claude Tag itself is not HIPAA-eligible, so protected health information must still be kept out of it.